**Q: About to deploy `claude-opus-5-6` in Microsoft Foundry. Any catches compared with Claude Opus 5.5?**

There are two to check. The first is hosting. Claude Opus 5.6 is available only hosted on Anthropic, whereas Claude Opus 5.5 (`claude-opus-5-5`) can be hosted on either Azure or Anthropic. That rules out Azure hosting and US Data Zone deployments for Opus 5.6.

The second is retention. Claude Opus 5.6 is a Covered Model, a category of models that require 30-day data retention unless you qualify to use them with zero data retention. Qualification is not something to assume. Ask your account team whether your organization qualifies, and settle that before you deploy the model.